Logged in to a bare server over SSH, the developer of a sound-effects library wants proof that the machine can convert clip descriptions into vectors for search by meaning. No client package is installed, but `curl` is.

Such vectors are called embeddings. Anthropic does not offer an embedding model, and one provider that does is Voyage AI by MongoDB. Its Atlas Embedding and Reranking API accepts ordinary HTTP requests, so a single command is enough:

```bash
curl https://ai.mongodb.com/v1/embeddings \
  -H "Content-Type: application/json" \
  -H "Authorization: Bearer $VOYAGE_API_KEY" \
  -d '{
    "input": ["Sample text 1", "Sample text 2"],
    "model": "voyage-4",
    "input_type": "document"
  }'
```

The model API key from MongoDB Atlas, stored here in `VOYAGE_API_KEY`, travels as a bearer token in the `Authorization` header. The JSON body names the texts in `input`, the model `voyage-4`, and the `input_type`. A model API key scoped to a geography uses that geography's endpoint in place of `ai.mongodb.com`.